A transcript scanner that skipped tagged text could miss words a person wrote, because anyone can type the same XML-style tags that Anthropic adds to `user` messages. For Compliance API remote session transcripts in Claude Enterprise, include the tagged text in every scan or review. Where Anthropic did add the tags, part or all of their contents may be left out without any flagging field, though emptiness alone doesn't establish an omission. The tags in question are `<system-note>` and `<session-context nonce="...">`.